**My test plan for user profiles on Amazon Bedrock: send a Claude request and fail the test if it errors. Good enough to catch a misplaced ID?**

It isn't. Amazon Bedrock doesn't read the `anthropic-user-profile-id` header, so a request carrying the user profile ID only in that header isn't attributed to your end customer, and you can't count on an error to reveal it. Your test could pass while attribution is missing.

Check where the ID lands instead. It belongs in the request body as `user_profile_id`: at the top level in general, or inside `additionalModelRequestFields` for `Converse`.

Check the client too. The SDK client for the Claude API puts the ID in the header, so don't use it with Amazon Bedrock. The latest `bedrock-mantle` SDK client puts the ID in the body.